While debugging a mobile app's backend, Yusuf used to watch Claude Code launch several actions at once, such as a shell command alongside a couple of file reads. When the shell command failed, the other actions were cancelled with it. He took to asking for one step at a time so that a single failure would not wipe out the rest.

That workaround belongs to older versions. Actions issued together are parallel tool calls, and Claude Code 2.1.161 (June 2, 2026) changed how they fail. A failed Bash command no longer cancels the other calls in the same batch, and each tool returns its own result independently.

On 2.1.161 or later, Yusuf can drop the one-step instruction. If a Bash command in a batch fails, the file reads beside it still return their results.